Unattended runs of Claude Managed Agents need a fixed rule for tool calls that stop for approval, which can happen under the `auto` permission policy (supported in the Anthropic Go SDK since 1.72.0). Approving every paused call with `allow` is never the rule to code. With no person watching, the application's event-stream loop should reply `deny`.